Podcasters upload episodes to a hosting service, and a background job on Claude Platform produces chapter titles. They click one button and never write anything to the model. The developer has shelved plans to seek Anthropic's approval, assuming that outside users disqualify the company.

They don't. A company can apply for Enterprise Frontier Safeguards (EFS, in beta) even when people outside it use a product it built on Claude. What matters is whether the product is a promptable offering, meaning outsiders prompt the model and receive open-ended responses. The chapter-title job is not one, so the application covers it together with the company's internal use.

For setup, the developer uses one user profile for the whole application. Had podcasters been able to prompt Claude and get open-ended answers, the application would not cover that product.